# How to add prompt support to a Python MCP client

A Model Context Protocol (MCP) server can define prompts, which are message templates with variables. Supporting them gives a Python client two abilities: listing every prompt that the server makes available, and retrieving one specific prompt with its variables filled in. Each ability takes one short async method. Both methods below belong to a client class whose `self.session()` returns the client's session with the server.

## Step 1: List the available prompts

Await the session's `list_prompts()` function and return the `prompts` attribute of the result.

```python
async def list_prompts(self) -> list[types.Prompt]:
    result = await self.session().list_prompts()
    return result.prompts
```

Callers receive a list of `types.Prompt` objects.

## Step 2: Retrieve one prompt

Accept the prompt's name and a dictionary that maps strings to strings. Forward both to the session's `get_prompt()` function, then return the `messages` attribute of the result.

```python
async def get_prompt(self, prompt_name, args: dict[str, str]):
    result = await self.session().get_prompt(prompt_name, args)
    return result.messages
```

## Step 3: Supply the arguments

Build the dictionary from the parameters that the prompt expects. Suppose the server has a prompt called `format_document` with a `doc_id` parameter, and the user wants to work on `plan.md`. With `client` as an instance of the class, the call looks like this:

```python
messages = await client.get_prompt("format_document", {"doc_id": "plan.md"})
```

The value `plan.md` is interpolated into the prompt template, so the messages that come back already name that document.